**`onUserVideoStatusChanged` as the place to subscribe to video**

`onUserVideoStatusChanged` is the Zoom Video SDK for Windows callback in which an app should subscribe to video, according to the `video-sdk/windows` skill of the partner-built Zoom plugin (anthropics/knowledge-work-plugins). The skill says that subscribing too early makes the video subscribe call return error 2. In its multi-user layout example, a user's video is subscribed to a window with the Canvas API, the SDK-rendered video option:

```cpp
user1->GetVideoCanvas()->subscribeWithView(user1Window, ...);
```

Here `user1Window` is the `HWND` created for that user. The guide `examples/video-rendering.md` covers this topic.